An exploit that once took weeks can now take an hour, according to the description of the Cyber 101 workshop that Anthropic runs with Tenex, and explaining why is one aim of its segment on the security frontier. The same segment addresses the claim that defense has to be a loop and not a queue, along with the places where a team's own judgment remains most important. The speaker for it is JJ Englert from Tenex.